**Slack retention policies and Claude**

Slack retention policies, the workspace's own rules for keeping messages, apply to the messages in Slack when people converse with Claude there. Those conversations also stay separate from claude.ai chat history, since each platform has a history of its own. In addition, a user's Slack conversations with Claude are deleted within 30 days if that user disconnects.